In the hookify plugin from anthropics/claude-plugins-official, the writing-hookify-rules skill warns that a rule's regex pattern can be too specific. It gives this case, where the path is written into the pattern:

```yaml
pattern: rm -rf /tmp  # Only matches exact path
```

The recommended replacement is `rm\s+-rf`. That version drops the `/tmp` path and uses `\s+`, meaning one or more whitespace characters, between `rm` and `-rf`.